One team at a fintech startup is split on tools: two people live in VS Code, one uses a JetBrains IDE, and another works almost entirely in the terminal. Their lead worries that adopting an AI coding agent will force everyone into a single app.

Claude Code does not require that. Besides the Code tab in Claude Desktop, it is available as a VS Code extension, a JetBrains plugin and a terminal CLI, and all of them offer the same agent, which reads the codebase, edits files, runs commands and asks permission before anything risky. The VS Code users take the extension, the JetBrains user takes the plugin, and the terminal user runs:

```
curl -fsSL https://claude.ai/install.sh | bash
cd <your-repo>
claude
```

Anyone who prefers the desktop app downloads Claude Desktop, signs in with the company account and opens the Code tab.